A warehouse-inventory tool calls an API path that its Go library has no typed method for. In one place the payload is already raw bytes, and in another it is a map. The developer is writing conversion helpers to force everything into one shape.

`client.Post` in the Anthropic Go SDK, which reaches undocumented endpoints, accepts several types on each side. For `params`, it takes an `io.Reader`, a `[]byte`, any object that `encoding/json` can serialize, or one of the library's "...Params" structs. For `result`, it fills a `[]byte`, an `*http.Response`, an object that `encoding/json` can deserialize, or a model that the library defines.

```go
params := []byte(`{"my": "object"}`)
var result map[string]any

err := client.Post(context.Background(), "/unspecified", params, &result)
```

This call, with a placeholder path and body, sends bytes and decodes the reply into a map. The result variable is passed by address, as `&result`.